**Reusing a floor layout in later tasks**

For a later task to pick up a floor layout with nothing attached, the layout has to reach the plant setup page, where `plant_setup.py find` retrieves it. That does not happen when the page is refused or the artifact tools are missing; Claude then tells the user the layout lives in the current task's `profile_path` alone and ends with the task. The word "saved", together with the page's name, waits for confirmation from `saved`. These instructions come from the `daily-production-report` skill in Claude for Manufacturing.